**Q: What's the actual code to hide my app once a Zoom Client View meeting launches?**

Client View, the Zoom Meeting SDK's full-page web UI, takes over the page. The Zoom plugin's `build-zoom-meeting-sdk-app` skill hides the host app with a CSS class. Inside the success callback of `ZoomMtg.init`, add `meeting-active` to both the root element and the body:

```javascript
// In ZoomMtg.init success callback:
document.documentElement.classList.add('meeting-active');
document.body.classList.add('meeting-active');
```

Two CSS rules then react to that class:

```css
body.meeting-active .your-app { display: none !important; }
body.meeting-active { background: #000 !important; }
```

The first rule removes the element marked `.your-app` from view, and the second turns the page background black. Both rules carry `!important`, and both apply only while the body has the `meeting-active` class.